Hoping for a tidier catalog, Ahmed has his Model Context Protocol (MCP) server shorten each description before advertising it, and he renamed one folder to `pdf-tools` without editing the instruction file inside.

Both changes violate the MCP Skills Extension (SEP-2640, created 2026-04-23, Final status), which serves skills, directories built around a `SKILL.md`. In a `skills/list` entry, the `frontmatter` object MUST be identical in content to the YAML frontmatter of the `SKILL.md` it describes, so shortened descriptions are not allowed. The final `<skill-path>` segment of the entry's `uri` MUST also equal `frontmatter.name`. These two fields of an entry agree correctly:

```json
"uri": "skill://pdf-processing/SKILL.md",
"frontmatter": {
  "name": "pdf-processing",
  "description": "Extract, fill, and assemble PDF documents",
  "metadata": { "version": "2.1.0" }
}
```

Ahmed restores the `pdf-processing` path and copies the frontmatter unedited. A shorter description has to be written in `SKILL.md` itself.